**Measuring token pacing after a run**

*I want to analyze how text trickled out during yesterday's Claude Managed Agents sessions. Which endpoint or filter lists the incremental chunks?*

None does. In the event deltas beta, the preview events `event_start` (which announces an upcoming event) and `event_delta` (which carries a piece of its text) exist only on the live stream. They are absent from `GET /v1/sessions/{session_id}/events`, and they are absent from the event history of every session thread as well. The API also gives you no way to ask again for deltas that a client missed.

For yesterday's sessions, the history holds the buffered events, such as each complete `agent.message`. To study the chunks in future runs, open the stream with `event_deltas[]` and record them in your own client as they arrive.